The `agent.mcp_tool_result` event of an MCP Task comes when the call ends. An MCP Task is an MCP call in a Claude Managed Agents (beta) session with async tools that can outlast the usual MCP tool time limit, and its events match those of any other MCP tool call. While it runs, the thread stays `running`, so runtime accrues. The agent cannot see the task's progress, even if the MCP server reports it.